**Q: I assume the noise filter in anthropics/claude-code-security-review isn't fixed, and I can adjust what it throws away. Correct?**

Correct. The false positive filtering in the Claude Code Security Reviewer GitHub Action can be tuned as needed for a given project's security goals. Out of the box, it excludes low-impact and false-positive-prone findings such as Denial of Service vulnerabilities, rate limiting concerns and open redirects. To adjust the filtering, the action has an optional input, `false-positive-filtering-instructions`, which takes the path to a text file of custom false positive filtering instructions. That input has no default value. More details on custom filtering instructions are in the repository's `docs/` folder.